**Which model a listener's subagent call uses**

Speed is the reason the email-agent demo (Anthropic's claude-agent-sdk-demos repository, TypeScript) sends a listener's subagent call to haiku when nothing else is specified. A listener script that wants another model can ask for `"opus"` or `"sonnet"`, and `"haiku"` can be written explicitly too.

```typescript
await context.callAgent({
  prompt: email.body,
  schema: { type: "object", properties: { summary: { type: "string" } } },
  model: "sonnet"
});
```

The setting is the optional `model` field in the `SubagentOptions` passed to `context.callAgent`.